**`exclude_activity_types[]`**

`exclude_activity_types[]` is an optional array parameter of `GET /v1/compliance/activities` in the Claude Compliance API. Any activity whose type appears in the list is left out of the results. It is mutually exclusive with `activity_types[]`, the parameter that selects types to include, so a single request can use one of the two but not both.

```
GET /v1/compliance/activities?exclude_activity_types[]=platform_workspace_members_listed
```